To save a few clicks each morning, Rosa, a university research engineer, built a scheduled task that launches Claude Desktop on her Windows workstation. Since then, remote connections to the compute server fail, yet they work whenever she opens the app by hand. She never chose to run it as administrator.

Her workstation uses a per-user OpenSSH client, the Claude Desktop 4.4212.0 or later option where `sshClientPath` names an SSH program under `AppData\Local`. One condition of that client is that Claude Desktop runs without administrator rights. The app can have those rights when a service, a scheduled task, or an SSH session starts it. With them, the per-user client doesn't make the connection, and the card "Ask your IT team to fix the configured SSH program" appears.

Rosa disables the task and starts Claude Desktop herself, without administrator rights.